**Stop reason `tool_use` under programmatic tool calling**

`tool_use` is the stop reason on a Claude API response that carries tool calls made by Claude's code in the code execution environment, the pattern called programmatic tool calling (PTC). It tells the client application that there are tools to run. The client executes each one itself and returns the results. The Claude Cookbook's PTC tutorial of November 24, 2025 (Python, `claude-sonnet-4-6`) does this for every tool call block in the response, looking up the local function by name in its `tool_functions` mapping:

```python
result = tool_functions[tool_name](**tool_input)
```

The output then goes back in a `tool_result` entry.